Options, RSUs (restricted stock units) and convertible securities all belong in the share count behind an implied price per share, which is why the count must be the diluted one. Minority interests, pension liabilities and operating lease obligations may also need adjusting for on the way from enterprise value to equity value, though only where they apply to the company. Both instructions are given to Claude by DCF Model Builder, the `dcf-model` discounted cash flow skill in anthropics/financial-services.